**Worked example: following one flight-search request through strict tool use**

This Python SDK call sends Claude Opus 5.6 a single tool marked strict. Strict tool use means setting `strict: true` on a tool definition so that Claude's tool inputs follow the tool's JSON Schema.

```python
import anthropic

client = anthropic.Anthropic()
response = client.messages.create(
    model="claude-opus-5-6",
    max_tokens=1024,
    messages=[{"role": "user", "content": "Search for flights to Tokyo departing June 1, 2026"}],
    tools=[
        {
            "name": "search_flights",
            "strict": True,
            "input_schema": {
                "type": "object",
                "properties": {
                    "destination": {"type": "string"},
                    "departure_date": {"type": "string", "format": "date"},
                },
                "required": ["destination", "departure_date"],
                "additionalProperties": False,
            },
        }
    ],
)
```

**Where the request goes.** The call uses the Messages API, whose endpoint is `/v1/messages`. Claude Opus 5.6 is just one possible choice here, since strict tool use is available on every model through that API.

**What happens to the schema.** The `input_schema` of `search_flights`, with its `destination` and `departure_date` properties, is compiled into a grammar. Structured outputs, the feature for getting validated JSON responses, relies on that same grammar pipeline. The tool schema is then cached temporarily, for up to 24 hours counted from the last time it was used. The window is measured from the most recent use, not the first one.

**What happens to the conversation.** The sentence about Tokyo and the response that Claude Opus 5.6 returns are treated differently from the schema: they are not retained beyond the API response. Two exceptions limit that statement. A model may have data retention requirements of its own that apply, and retention may be needed to comply with law or to combat misuse.